**Decision guide: does a redesigned Claude project fit your task?**

The answers below reflect what Anthropic stated on September 17, 2026, when redesigned projects launched in beta in Claude Code. In these projects, threads do the work and a coordinator directs them.

**Does the work divide into parallel parts?** Anthropic's examples do. In one, the goal is lower checkout p75 (75th percentile) latency for an app, and Claude profiles each endpoint, tests optimizations and opens pull requests (PRs) in parallel threads. In another, API, web and mobile repos are connected to retire a deprecated v1 endpoint. Claude creates a thread per repo to migrate callers, run tests and open PRs, then reports which PRs must merge first.

**Is one part large by itself?** A thread can break its delegated work into pieces with subagents, loops and workflows when needed, so large assignments finish faster.

**Are usage limits a concern?** Projects can reach them faster, because several threads can run at once and each is a full Claude Code session. You can check project-specific usage and pick the model and effort levels for both the worker threads and the coordinator chat.

**Must the work run on your machine?** Threads ran in the cloud at launch. Anthropic said that running them on your machine, next to your local tools and code and behind your network, was coming very soon.

**Which plan are you on?** Anthropic planned to reach more Claude Code users on Pro and Max over the week after launch. Team and Enterprise plans, and updated projects across all of Claude, were to come after that.

**Do you already have projects?** On Pro and Max, Anthropic said existing projects would keep working as before and be upgraded as the rollout expands to chat and Cowork.